**Self-test: name the ToolUniverse resource**

The ToolUniverse desktop extension in the Claude Desktop App connects Claude to third-party scientific resources, whose accuracy, completeness and availability ToolUniverse does not take responsibility for. Each item below describes a need and then names the resource that meets it.

*Literature and knowledge bases*

1. A reviewer needs metadata for a DOI. Crossref handles DOI registration and metadata.
2. A student wants biomedical literature that is open access. Europe PMC fits, while PubMed is the biomedical literature database.
3. An analyst wants AI-powered literature analysis. Semantic Scholar provides it.
4. A librarian needs a comprehensive database of scholarly works. OpenAlex is that database.

*Genomic and health data*

5. A biologist asks how a gene's expression differs by tissue. GTEx has tissue-specific gene expression.
6. A geneticist asks how a variant relates to disease. ClinVar covers that relationship.
7. An epidemiologist looks for genome-wide association studies. The GWAS Catalog holds them.
8. An oncology group needs cancer genomics data. TCGA supplies it.
9. A clinician asks for Online Mendelian Inheritance in Man. Its abbreviation is OMIM.

*Research tools and APIs*

10. A researcher wants a network of protein-protein interactions. STRING provides one.
11. A team needs pathways. Reactome is a biological pathway database, and KEGG offers pathway and disease information.
12. A colleague asks about a protein's family and domains. InterPro answers that.

*One resource in two groups*

13. OpenTargets appears among the knowledge bases for insights into systematic drug target selection, and among the research tools for target-disease associations.